Drilling into an organization's Claude usage often takes more than one question, and Enterprise plan users do not have to begin again each time. A follow-up carries over the context of what was already asked, so each new question can build on the previous answer. Anthropic lists this behavior as part of Analytics Chat, the feature in which Claude answers usage questions.